**Chat has `deleted_at` set in Anthropic's Compliance API. Message `content` comes back empty, files null. Expected?**

Yes, that matches the documented behavior of `MessageListResponse`, the Compliance API object that represents a single message in a chat conversation. When the chat's `deleted_at` is set, the message's fields take these values:

- `content` is an empty list.
- `files` is null.
- `generated_files` is null.
- `artifacts` is null.

Two details matter when you parse these messages. First, the condition is the `deleted_at` of the chat that the message belongs to. Second, the emptied fields differ in form: `content` remains a list with nothing in it, while the other three fields are null rather than empty lists, so code that loops over them needs a null check.